# Go or no-go gates for a pause-preserving restore

Use these gates when you restore the database of a self-hosted Claude Managed Agents server and agents must stay paused. A "no" at any gate means you don't advance.

**Gate A, before the restore**
- Is automated sync off in Argo CD or a similar tool? Left on, it can revert your changes and restart stopped components.
- Are your workers and the applications that call the server stopped?
- Is the `sandbox` service stopped on Docker Compose, or each `cma-dispatcher` Deployment at 0 on Kubernetes?
- On Kubernetes, where pods keep running, has each suspect sandbox been stopped?

**Gate B, servers running alone**
- Are the agents paused again and the forced stops repeated?
- Is each session that ended after the backup archived, and each deleted one deleted again? A `running` session refuses both, and an `idle` one with a queued message can refuse the archive. Pause its agent and retry at `paused`. An interrupt can make the agent answer a queued message again.

**Gate C, before workers and sandboxes start**
- Are `/workspace` files copied for the sessions you just archived and for those newer than the backup? Those files are lost after sandboxes start.
- Is `CMA_SANDBOX_WORKSPACE_KEEP` in `.env`, or `dispatcher.retentionDays` in each sandbox values file, set to `0` for the release being started? This protects the `/workspace` of idle sessions.

**Gate D, before applications start**
- Did a new session with an unpaused agent run a command?

**Gate E, before automated sync returns**
- Does everything run again, and does the tool's source match what you deployed?